**Q: Why is Claude Desktop on Windows asking me before it starts my project's dev server? My Code session is in Bypass mode, so I figured there'd be no prompts.**

If your app runs under an organization's configuration on a third-party (3P) deployment, the prompt is expected. Claude Desktop v5.1231.0 (2026-11-10) changed Code sessions on Windows under an organization's configuration to ask before starting a project's dev server in the Auto and Bypass permission modes. That brought Windows in line with macOS and Linux. Switching from Bypass to Auto won't remove the question, because the change covered both permission modes.